**Q: Where in an MCP discovery reply do I see whether the server does tools, prompts or resources?**

Look at the `capabilities` field. In the Model Context Protocol (MCP) specification version 2026-07-28, `server/discover` returns a `DiscoverResult`, and `capabilities` describes what the server supports, such as tools, resources and prompts. This excerpt comes from an example weather and resource server:

```json
{
  "capabilities": {
    "tools": {},
    "resources": {}
  }
}
```

The example has a key for `tools` and a key for `resources`, each with an empty object as its value. A client can present the supported capabilities from this one field instead of probing the server with separate `tools/list`, `prompts/list` and `resources/list` requests.